After buying a competitor, a commercial cleaning company inherits 150 service contracts. Its Python script sends them off one at a time and stitches the notes together by hand. Dynamic workflows in Claude Managed Agents (beta) replace that loop: the agent writes a workflow, a program that runs many agents in phases, and the server executes it in the background as a workflow run.

```python
agent = client.beta.agents.create(
    name="Contract Reviewer",
    model="claude-opus-5-6",
    system="You review contracts. When you're asked to review more than a few contracts, start a workflow run that reads them in parallel and combines the findings. Review one or two contracts yourself, without a run.",
    tools=[{"type": "agent_toolset_20260401",
            "default_config": {"permission_policy": {"type": "auto"}},
            "configs": [{"name": n, "enabled": False} for n in ("web_fetch", "web_search")]}],
    multiagent={"type": "multiagent_20261001", "workflows": {"type": "enabled"}},
)
```

The call lists no roster (named agents to delegate to) and no advisor model, because dynamic workflows need neither. The Python SDK needs release 1.13.0 or later for these types, and it sets the `managed-agents-2026-04-01` beta header automatically. Amazon Bedrock accepts only the older `coordinator` type, which can't start runs. Each agent in a run uses tokens, so the session needs a budget.